For a web app to keep bookings, inventory, customer records or form submissions from one visit to the next, it needs a persistent database. Claude users can get one through the Macaly Cloud plugin, according to its marketplace listing. The same plugin lets them add user accounts and sign-in to an app, and allow people to submit information and later update it.